**Annotated conversation: a status question in the middle of an eval**

Maya is using `/claude-api hillclimb`, the workflow in which an agent changes a Claude-powered app, reruns a fixed eval and compares scores. The eval for round 3 has been running for a while.

> **Maya:** How far along is it?
>
> **Agent:** 41/60 done, about 900 seconds left.

The agent can answer because its main session is free. Eval runs last anywhere from minutes to hours, so the eval command was started as a background `Bash` call. It was not handed to an `Agent` subagent. The loop has exactly one subagent, the analyzer, and the main session may spawn it during this wait when that is useful.

The one-line reply comes from the runner itself. The eval scaffold's runner prints `k/N done ... ~Ns left` every 30 seconds, giving the completed share and an estimate of the seconds remaining, and it mirrors that line to `vN/progress.txt`, here `v3/progress.txt`.

Later, the completion notification for the background command arrives.

> **Maya:** So we have a score?
>
> **Agent:** One moment, checking the output files.

The notification proves only that the runner process exited. This eval has 20 cases (N) with 3 repetitions each (R), so the agent looks for 60 rows in `v3/results.jsonl` and confirms that `v3/summary.json` exists. Both checks pass.

> **Agent:** All 60 rows are there. I've rebuilt `report.html`; the score and path are below.

The order matters in that last message. `report.html` is regenerated with the report builder, in its full or lite form, once the results are verified on disk, and the next change is picked only after that.